Developers leaving Claude Sonnet 4.5 ahead of its November 30, 2026 retirement on the Claude API were given a resource and a destination when Anthropic announced the deprecation on September 30, 2026. The resource was Anthropic's migration guide, where each starting model has a checklist. As for the destination, the notice read: "We recommend moving to Claude Sonnet 5.5."